`bedrock-invoke` and `vertex-raw-predict` are formats of the `gateway` provider in self-hosted Claude Managed Agents for which the `streaming` setting is off by default. A server that uses either format and leaves that default alone doesn't stream model replies. If only long replies fail on such a server, raise the read timeouts of the model gateway and its proxies to match `limits.model_call_timeout`.